Rafael's solar installation company expected a warehouse owner to sign this month. Then an email arrived saying the project was "delayed until next quarter," and the expected date in HubSpot stayed where it was.

The close-date check in `crm-autopilot`, a skill in Anthropic's small-business plugin, is built for that mismatch. It asks whether the latest email or meeting references a revised timeline that conflicts with the deal's current `closedate`, the HubSpot field for the close date. Phrases that count as evidence include "pushing to Q3," "we'll sign by end of month," and "delayed until next quarter," so the timeline can move earlier or later.

The skill tells Claude to propose an updated date, shown as current → proposed. Rafael compares the two, and the new date is written only if he approves it.